A yoga studio records its online classes through an app built on the Zoom Video SDK, and the owner asks her contract developer, Mateo, how much the recording feature is being used. Mateo needs a usage report rather than a list of files. In the Zoom Video SDK API, the operation for this gets the cloud recording usage report, and its operation ID is `vsdkReportCloudRecording`:

```
GET https://api.zoom.us/v2/videosdk/report/cloud_recording
```

It is filed under the Video SDK Reports tag in the endpoint inventory of the partner-built Zoom plugin for Claude. A separate Cloud Recording tag covers the recordings themselves, such as `GET /videosdk/recordings`, which lists an account's recordings. Mateo wants the report path, with the underscore in `cloud_recording`, and he looks up its exact scopes on the Zoom API Hub operation page first.